**`plugin_not_available`: ownership, marketplace, approval and scanning causes**

`plugin_not_available` is the `400` error that the Claude Tag API (beta, Claude Enterprise only) returns when a plugin can't join a Bundle. Its causes include these:

* Neither does your organization own the plugin nor does Anthropic publish it, as with a member's own plugin.
* It comes from an Anthropic-published marketplace that your organization has hidden.
* It's one of the plugins from Anthropic's marketplaces that first need the marketplace added or the plugin approved in claude.ai.
* Content scanning withholds it.